**What's the right way to benchmark a prompt caching change on the Claude API? My harness averages cost over every request.**

Change the harness so that it measures a warm cache, one that already holds your prompt prefix. Send the sample requests sequentially, one after another, and begin measuring at the second request.

Without that, the 1.25x cache writes dominate the numbers. A change that really does save money then shows up as a cost regression, and you may revert it by mistake. So drop the first request from the average, and if your harness fires the whole sample at once, switch it to sequential order for this measurement.